Scheduling a half-hour meeting sounds simple until you have to decide who attends. A developer on a fleet-maintenance dashboard plans to connect the company's cloud environments to its Anthropic organization, and she wants the right people invited the first time.

Linking a cloud account in Anthropic's Verification Portal always involves an admin of the cloud account, because that person runs a short setup in the cloud to grant verification access. Which admin depends on the provider:

- **AWS:** an AWS account admin.
- **Google Cloud:** a project owner.
- **Microsoft Azure:** a directory admin and a subscription owner.

For the dashboard's Google Cloud project she invites the project owner. For its Azure subscription she needs both the directory admin and the subscription owner. Her own role on the Anthropic side, such as Admin in the Claude Console, is a separate requirement.